**Endpoint status** and **Block rate** both describe the AI security server that gives allow or deny verdicts for Inference hooks in a Claude Enterprise organization. **Endpoint status** takes one of four values: Healthy, Tripped, Not enforcing, or Not configured, the last of which appears before an endpoint has been saved. **Block rate** gives denials as a share of the server's verdicts, and the Inference hooks settings page shows it while the rollout percentage is below 100.